**Do deployed MCP clients and servers need changes for the six-month release cycle?**

Operators of deployed Model Context Protocol (MCP) clients and servers face no new requirements from the move to a six-month specification release cycle. Messages, schema and version negotiation are untouched, and the date-based specification versions already in use stay valid. The change is confined to contribution and release processes, because the proposal behind it, SEP-3398 (Release Cycle Updates, accepted 2026-10-14), is a Process SEP.